A hardcode, a formula inconsistent with its neighbors, or a failure in an edge case counts as risky, and Claude is told to label such a spreadsheet finding Warning. Color coding, layout and naming are questions of style or best practice, and findings about them get the label Info. Both definitions belong to the audit-xls skill, found in Anthropic's GitHub repository anthropics/financial-services under the earnings-reviewer agent plugin.